Someone chatting with Claude Sonnet 5.6 on claude.ai or in one of the Claude apps may want to see the system prompt the model runs with there. Anthropic makes that text public. To find it, open the release notes on platform.claude.com and go to the system prompts area, which has an entry dedicated to Claude Sonnet 5.6 (`claude-sonnet-5-6`).